**List Slack Workspaces and List Slack Channels in an audit**

List Slack Workspaces and List Slack Channels are the Claude Tag API endpoints (beta, Claude Enterprise only) used to audit settings in every channel. Call List Slack Workspaces with `include_inherited` set to `true`. Then, for each workspace, call List Slack Channels with the same parameter. Read every page of each list. An organization that connected a Slack Enterprise Grid also lists the channels stored under the Grid's ID.